The verbosity-bias instruction is a line that belongs in the prompt of any LLM judge (a model that grades outputs) in a Claude Platform eval. It tells the judge not to reward length for its own sake. Without that instruction, judges reliably prefer longer answers, so the scores of the variants being compared can reflect word count.